**Software, retail, banks: does `/comps` treat them all alike?**

No. The `/comps` command in Anthropic's anthropics/financial-services repository lists industry-specific metrics to add to a comparable company analysis, beyond the standard operating and valuation figures. For Software/SaaS companies the additions are ARR (annual recurring revenue), Net Dollar Retention and Rule of 40. Retail companies get same-store sales and inventory turns. For the Financials category, the command lists ROE (return on equity), ROA (return on assets) and Efficiency Ratio. Choosing these extras is part of the data-gathering stage of the workflow.